**I run each eval prompt several times per variant. How do I record the individual runs in hillclimb state, and do I number them from 1?**

Numbering starts at 0. The hillclimb state schema (v2) records each repetition of an example for a variant as a `RepResult`, stored in the array at `results[variant_id]`. It holds `scores`, an object that maps metric ids to numbers. The optional fields are `rep`, `status`, `explanation`, `model`, `perf`, `attachment` and `transcript`, where `transcript` is a `Turn[]` list of conversation turns.

`rep` is 0-based and defaults to the array index, so you can omit it when the runs are in order:

```json
"results": {
  "v1": [
    { "scores": { "correct": 1 } },
    { "scores": { "correct": 0 } }
  ]
}
```

Those two entries are rep 0 and rep 1.